A bookkeeper for a landscaping firm is setting up her first month-end close with Claude and wants the currency, country and year end taken from the accounting system, not typed by hand. The month-end-prep skill in Anthropic's Small Business plugin names two Xero connector tools for this:

- `get_organisation_info` returns the organisation's base currency and country.
- `get_organisation_financial_year` returns the financial year end.

The skill's Xero reconciliation reference attaches a warning to every tool name it lists. The names come from the Xero connector's published surface, and each one should be confirmed against the connected server before the first live close. Since this is her first run, she checks that both tools exist on her connected Xero server under those names before relying on them.